Pausing new meeting-create requests, alerting, and failing fast together form the second line of defense when a Zoom integration cannot refresh its access token. Retrying the token exchange comes before any of these as the primary response. The Zoom plugin's reference "Distributed Meeting Creation and Event Processing with Fallbacks" (repository anthropics/knowledge-work-plugins) records this pairing in its fallback matrix under the failure named "Token refresh failure".